On his desktop, Tomasz keeps a document with his steps for cleaning survey data, a short script he runs, and a reference sheet of category codes. Whenever survey work comes up, the market researcher pastes the steps and the sheet into Claude before asking his actual question.

A skill can hold that material. In Claude, a skill is a set of written instructions, optionally accompanied by scripts and reference files. His steps become the instructions, and the script and code sheet can go with them. Scripts and reference files aren't required, so a skill may consist of instructions alone.

Claude loads a skill when the task it is given calls for it, so the survey skill comes in when Tomasz asks for survey cleaning. He adds it in claude.ai or the Claude desktop app from **Customize** in the sidebar (or **Plugins**, if the sidebar shows that).